Claude Fable 5.1 and Claude Opus 5.5 are the two models that accept an effort setting in a system message's `output_config` on both Bedrock routes. Claude Mythos 5.1 is listed for Claude in Amazon Bedrock and not for InvokeModel. Claude Opus 5.6, Sonnet 5.6, Fable 5.2 and Mythos 5.2 are listed only for the InvokeModel API. An InvokeModel caller adds `mid-conversation-output-config-2026-07-01` to the `anthropic_beta` array in the request body to enable this beta, per-message `effort`.